**Before and after: trimming an over-scoped weekly digest key**

A weekly email for team leads reports four things about a Claude Enterprise organization: usage and cost, members waiting on a higher spend limit, Claude Academy enrollments, and the current IP allowlist. It changes nothing. The first proposal for its Enterprise Admin API key listed these scopes, meaning the permissions the key holds:

```text
read:analytics
read:spend_limits
write:spend_limits
read:academy
read:ip_allowlist
write:ip_allowlist
```

The trimmed version:

```text
read:analytics
read:spend_limits
read:academy
read:ip_allowlist
```

**Kept: `read:analytics`.** The digest draws engagement and adoption figures from the Claude Enterprise Analytics API and token usage and cost from the Usage and Cost Analytics API. A single scope reads both, so no second analytics scope is needed.

**Dropped: `write:spend_limits`.** In the Spend Limits API, `read:spend_limits` already returns members' increase requests and the limit that applies to each member. The write scope exists to approve or deny those requests and to set or clear per-user limits, which the digest never does.

**Kept: `read:academy`.** It reads Claude Academy enrollments through the Admin API. Whoever holds the key can read members' email addresses through it.

**Dropped: `write:ip_allowlist`.** The Admin API IP allowlist endpoints are in beta and have two scopes. `write:ip_allowlist` both reads and replaces the allowlist, which made the original pairing redundant: a key with the write scope has no need for the read scope. Since the digest only displays the list, the read-only `read:ip_allowlist` is the one to keep.